A greenhouse monitoring script on a patchy rural network sends sensor summaries to Claude. Some nights the log says only "failed", and the developer cannot tell whether the link was down or the request ran out of time.

Two exception classes in the Anthropic Python SDK distinguish these cases. `APIConnectionError` is raised when the SDK can't reach the API, and its subclass `APITimeoutError` is raised when the request times out. The `__cause__` attribute holds the underlying exception. Because the timeout class is a subclass, its `except` clause goes first:

```python
import anthropic

client = anthropic.Anthropic()
try:
    client.messages.create(
        max_tokens=1024,
        messages=[{"role": "user", "content": "Summarize: humidity 71%."}],
        model="claude-opus-5-6",
    )
except anthropic.APITimeoutError as e:
    print("Timed out:", e.__cause__)
except anthropic.APIConnectionError as e:
    print("Unreachable:", e.__cause__)
```

A handler for `APIConnectionError` alone would catch both, and logging `__cause__` records the lower-level failure.